Dmitri builds mobile screens and does everything inside his editor. He likes the idea of one command that commits, pushes, and opens a pull request, but he worries about it publishing half-finished work before he has said yes.

In the Claude Code VS Code extension, and in the Desktop app's Code tab, `/ship` can show a card that waits for his answer before the commit and the push. Choosing **Allow** lets `/ship` commit, push, and open the pull request, and Claude then reviews the change. Choosing **Deny** ends `/ship` with no review at all. A watch that's already running, which is Claude's ongoing work on a pull request, continues after **Deny**.

Dmitri won't always see the card. In some cases, such as a public repository or sandboxing turned on, `/ship` in VS Code and the Desktop app skips both the card and its own commit and push.